A straight answer to money questions is the reason Anthropic gives for keeping ads and sponsored recommendations out of its account-connected money feature, just as they are absent from the rest of Claude. For the same stated reason, the feature doesn't offer its own credit cards, loans, or savings accounts. This policy describes Personal Finance in Claude, introduced on November 5, 2026.